Fatima administers Claude for a design agency. A copywriter mentions he has used Claude with his work email for a year, yet he is missing from her member list, and a new hire signed up on her own yesterday.

The missing step is domain claiming in Claude Enterprise. Until an organization claims its domain, people on it can sign up outside the organization, where none of its controls reach them. Non-Enterprise accounts already created with a work email stay outside too, along with everything done in them.

Claiming requires a verified domain, restricted organization creation on it, enforced single sign-on and live provisioning. It cannot be reversed. Existing personal accounts on the domain get a 30-day migration window from the start of the claim and are deactivated in every case, so Fatima should warn those members first.